**Claude Tag billing by location**

Claude Tag billing depends on where in Slack the work is requested. Usage in a channel, where Claude acts with its own service accounts, bills to the organization. Usage in a one-to-one direct message (DM), where the session runs on the user's own claude.ai account, bills to that user's seat and not to the organization's service key.